A QA tester notices that the research analyst's answers appear all at once instead of typing out gradually, and she wants to read the code connecting the chat window to the hosted agent.

In the Chat SDK × Claude Managed Agents quickstart (`managed-agents/chat-sdk` in anthropics/claude-quickstarts), that code is `src/managed-agents.ts`. It is the bridge between the chat surface and Claude Managed Agents, the agents Anthropic runs server-side. Three things live there: the turn loop, the token previews, and the session ownership check.

Token previews (`event_deltas`) are what let a reply stream token by token. They are gated per organization while the 2026-07-01 Managed Agents update rolls out. Without the gate, everything still works and replies arrive whole instead of streaming, so what she sees may be expected for her organization rather than a bug in the bridge.